The QuickDesign skill includes a quality check that Claude runs before submitting a `nano-banana-2` edit prompt for UGC (user-generated content). Claude re-reads the prompt and strips out "photo-realistic", "high-resolution", "professional" and "studio quality" if any of them appear. According to the skill, these words trigger regeneration, meaning the model renders a new image instead of modifying the user's avatar photo.